`best_variant` and `headline_metric` are id references inside the optional `summary` object of a hillclimb v2 `state.json` for Claude Platform eval reports. The first is a variant id and the second is a metric id. `headline_metric` names the metric over which the `test`, `val` and `train` values, each a `SplitScore`, were computed, and it titles the score-by-split chart. Among the three splits, `test` is the headline score and is shown with CI (confidence interval) bars.